`stop_reason` is the value that an application should handle once a Claude Messages API stream completes. In a stream it starts out as `null` in the `message_start` event and is filled in by the `message_delta` event near the end. The delta of a completed stream from `claude-opus-5-6`, for example, looks like this:

```json
{"stop_reason":"end_turn","stop_sequence":null}
```

`end_turn` is one possible value, and the application should be prepared to handle each of them.